Code that logs each successful Claude Messages API call can pull everything from one JSON object. Token counts are `input_tokens` and `output_tokens` inside `usage`. The identifier, such as `"msg_01234"`, is `id`. Generated text lives in the `content` array, in blocks shaped like `{"type": "text", "text": "..."}`. Why generation ended is in `stop_reason`, next to `stop_sequence` and `stop_details`; in Anthropic's sample of a naturally completed reply, those three are `"end_turn"`, `null` and `null`. The object itself is labeled `"type": "message"` and `"role": "assistant"`.